**Foundry hosted on Azure: can I use Claude Fable with keep-tail compaction?**

Claude Fable is not on that list, and neither is Claude Mythos. Microsoft Foundry (hosted on Azure) has the shortest model list of any platform for keep-tail compaction, with seven models: Claude Opus 5.5, 5 and 4.8; Claude Sonnet 5.6, 5.5 and 5; and Claude Haiku 5.5. The feature, which summarizes older turns while you send the most recent ones word for word, is in beta on the Messages API under the header `compact-2026-09-04`. If you need Claude Fable 5.2, 5.1 or 5 on Foundry, the Microsoft Foundry (hosted on Anthropic) option lists all three.